**Our support team needs exactly one tool from a connector, nothing else. Is it all or nothing?**

You can grant a single tool. In a Claude Enterprise custom role, open the Connectors tab and set that connector to "Custom." Set the one tool to "Always allow" or "Needs approval," and leave the remaining tools "Blocked."

The connector appears in the members' connector menu because it has at least one granted tool, while the blocked tools are grayed out in connector settings. Two things can change the result: the organization-wide tool policy caps whatever the role grants, and another role held by the same member can grant more, since the most permissive grant wins across roles.